**Apple's on-device model or Claude?**

*I'm new to Foundation Models. When should my app call Claude instead of Apple's local model, and does supporting both mean two integrations?*

Apple's on-device model is quick, private and usable offline, but it is sized for light tasks. Move up to Claude when a job needs larger context, frontier reasoning, or server-side tools like web search and code execution. The beta Claude for Foundation Models Swift package exposes Claude through the same `LanguageModelSession` API, so switching comes down to changing the `model:` argument:

```swift
let model = ClaudeLanguageModel(name: .sonnet5, auth: auth)
let session = LanguageModelSession(model: model)
```

Here `auth` is your credential setting. Your app chooses which model each session receives.